**Q: If openshell-policy has already proved my policy fits inside the signed ceiling, why does the demo also have `make enforce-check`?**

A proof in the `openshell-policy` quickstart (anthropics/claude-quickstarts) compares two files, and whether the sandbox then holds the line depends on where it runs. Behind an egress proxy that intercepts TLS, for example, OpenShell sees no requests, and method and path limits are not enforced. `make enforce-check` is the one step that tests your host instead of the quickstart's code. It uses one throwaway sandbox to send four requests: a read, a write, a request to another host and a request from another program. For each, it looks for OpenShell's own decision, and a passing run prints four "ok" lines.